Ten models support the beta `mid-conversation-output-config-2026-07-01`, which enables per-message `effort` through the `output_config` of a system message: Claude Opus 5, Opus 5.5, Opus 5.6, Sonnet 5.5, Sonnet 5.6, Haiku 5.5, Fable 5.1, Fable 5.2, Mythos 5.1 and Mythos 5.2. On the Claude API and Google Cloud Vertex AI, any organization that sends the header has access. Claude Platform on AWS excludes the Mythos models. Sonnet 5.5 and Haiku 5.5 need thinking on.